Quick setup is the 2-minute option in the cold-start interview of the corporate-legal plugin, part of Anthropic's claude-for-legal repository. It records the user's role, practice setting and jurisdiction, along with module selection, meaning which of M&A, board, public and entity management apply. For four items it supplies working defaults rather than the user's own values: materiality thresholds, issues-memo format, board-minutes format and disclosure-schedule format.